A lawyer with a dozen employer clients asks a plain question before relying on a new tool: while it works on one client's file, will it look at another's? For the employment-legal plugin in Anthropic's claude-for-legal repository, the answer depends on the `Cross-matter context:` flag in the practice-level CLAUDE.md, the practice profile file. The flag is `off` by default. The plugin keeps each engagement in its own folder under `matters/`, and with the flag off, the matter-workspace skill instructs that a skill working in matter A never reads files in `matters/B/` for any other `B`. The skill states the rule without exceptions and describes it in these words: "This is the confidentiality guarantee the setting exists to provide." A lawyer who has never changed the flag is in this default state.